Ratings that reflect a team's real positions come from telling Claude to judge each clause against the team's playbook, not against textbook terms. Redlines that can go to the other side come from asking for paste-ready wording together with a rationale that counsel will accept. A review that concentrates on risk comes from limiting standard clauses to a single line. These three choices are what make Claude Academy's contract redlining prompt for Claude Cowork work.